# Write scopes and the connector app

The remote Microsoft 365 connector, which Anthropic hosts for Claude Desktop on 3P, acts through delegated Microsoft Graph permissions called scopes. The scopes are approved on the Anthropic connector app, shown as **M365 MCP Server for Claude** under **Enterprise applications** in the Microsoft Entra admin center. The rule for changing data is that the write scope matching an action must be approved for a user on that app before Claude can take the action for them.

Eight scopes are write scopes: `Mail.Send`, `Mail.ReadWrite`, `MailboxSettings.ReadWrite`, `Calendars.ReadWrite`, `Files.ReadWrite.All`, `ChatMessage.Send`, `ChannelMessage.Send`, and `Chat.Create`. An earlier approval does not extend to them. Tenants that consented before Anthropic added these scopes keep read-only access until the scopes are approved.

One app serves two products, because the Microsoft 365 connector in claude.ai uses it as well. An administrator who approves the write scopes for the whole tenant with claude.ai in mind thereby opens write actions to all remote connector users in that tenant. Two routes produce this broad approval. One is the admin consent link:

```text
https://login.microsoftonline.com/YOUR_TENANT_ID/adminconsent?client_id=07c030f6-5743-41b7-ba00-0a6e85f37c17
```

The other is **Grant admin consent for {your organization}** on the app's **Permissions** page. Each approves everything that the connector requests, including the write scopes.

The write-action controls described here concern the connector service at `microsoft365.mcp.claude.com`. Organizations with a FedRAMP or GovCloud deployment should raise write actions with their Anthropic representative.